**Matching Claude products to teams in an investment firm**

Chapter 16 of Anthropic's guide "The AI investment firm," titled "The Claude stack on the buy side," starts from the observation that different groups within a firm work with different Claude products. It assigns Claude Code to everyone who writes code. Investment and operations staff get the Claude app and Claude for Microsoft 365. Research uses Claude Enterprise together with financial-data connectors, and the Claude Agent SDK (software development kit) serves the agents that the firm builds itself.

For engineers, Claude Code operates in the firm's codebase and can be reached from four places: the terminal, a code editor, the browser, or Slack. Typical requests include mapping a repository and modernizing legacy code. Claude Code can also take a ticket and turn it into a pull request whose changes span many files.

Investment and operations staff meet Claude inside familiar office software. Claude for Microsoft 365 works within Excel, PowerPoint, and Word. The guide says that it builds and edits models while leaving formula relationships intact, cites the cells that support its answers, and follows errors back to their root cause. If an analyst moves on from the model to a memo or a deck, Claude carries the context along.

The Claude Agent SDK is related to Claude Code, because it packages the agent loop behind Claude Code as a library. With it, a firm's developers can write their own agents for research, risk, reconciliation, or surveillance. These agents work with the firm's data and follow the firm's methods.